Claude Managed Agents, in beta on the Claude API under the header `managed-agents-2026-04-01`, is not eligible for zero data retention (ZDR). One exception applies: self-hosted Managed Agents under Legacy ZDR. Sessions in Managed Agents are stateful resources, and the transcript of a session stays stored until you delete it.